A plant's ability to trace its lots depends on the supplier keeping lot identity intact through its own process, and the lot traceability clause requires exactly that. Advance notice of a change in process, sub-tier supplier or location is secured by change notification. Audits by the plant, its customer and the regulator are permitted under right of access, and holding records for a stated period falls under record retention. These four supplier obligations are among the quality clauses in `quality-clauses.md`, a reference file for the supplier-quote-request skill in Claude for Manufacturing.